**Odd one: rolling back to an old plugin version in Claude Enterprise fails with a 409 about a skill name. I didn't upload anything, so will waiting clear it?**

Check the `error_code`, because the Plugins API served-version change (`POST /v1/organizations/plugins/{plugin_id}`) uses `409` for different problems.

Yours is `skill_name_taken`. The plugin sits in your library marketplace, and an organization skill now uses the same name as a skill in the version you chose. Resolve it in one of three ways: choose another version, upload a version with that skill renamed, or remove the organization skill in claude.ai.

The `409` to retry shortly is the one with no `error_code`. It means an upload to this plugin, or another served-version change, is still in progress.